**Our identity provider throws an error about offline_access when people sign in to Vertex from Claude Desktop. I never asked for that scope. Where does it come from?**

It is part of the default. In Claude Desktop on 3P, the `inferenceVertexWorkforceOidc` object (since 1.10628.0) describes the OpenID Connect provider used for Workforce Identity sign-in. Its `scopes` attribute is a space-separated string that defaults to `openid profile email offline_access`.

Since your provider rejects `offline_access` on this client, turn on the boolean `omitOfflineAccess`:

```json
{
  "clientId": "<client-id>",
  "issuer": "https://idp.example.com",
  "omitOfflineAccess": true
}
```

Enable it only in that situation, because users then have to sign in again each time the token expires.